A plugin marketplace can belong to the organization, or it can be one member's personal marketplace. To list one kind in Terraform, the Anthropic provider offers a string argument with two values: `user` for members' personal plugin marketplaces and `organization` for those of the organization. The argument is `owner_type`, an optional setting on the `anthropic_beta_plugin_marketplaces` data source. For members' personal marketplaces, write:

```hcl
owner_type = "user"
```